**Is there a recorded talk where Warp explains how its agents improve themselves? Who's in it?**

Yes. It is an on-demand webinar on claude.com titled "How Warp builds self improving agents on Claude". Warp founder and CEO Zach Lloyd joins Anthropic's Applied AI team for a technical look at self-improvement loops, the cycles in which an agent's feedback from people is captured and turned into updates to its skills. The page names three featured speakers: Carly Ryan of Applied AI at Anthropic, Tina Karraz, a Growth AE at Anthropic, and Zach Lloyd of Warp.